When an organization wants to retire an external identity provider that it registered for workload identity federation (WIF) on the Claude API, it archives the provider's federation issuer record. That job belongs to the beta Archive Federation Issuer endpoint:

```
POST /v1/organizations/federation_issuers/{federation_issuer_id}/archive
```

Put the issuer's ID in the path and authenticate with an `org:admin` OAuth access token, not an Admin API key. Federation rules that are still live and point at the issuer must be dealt with first, or the call is rejected with a 400.